**`O_NOFOLLOW` and host support for self-hosted Managed Agents memory**

`O_NOFOLLOW` is required by the self-hosted Claude Managed Agents worker whenever it opens memory files. The worker is the process on your host that downloads memory stores into the sandbox and syncs them back. Memory stores in self-hosted sandboxes need a POSIX filesystem, and the `O_NOFOLLOW` dependency is the reason Windows hosts are not supported. The feature is in beta on the Claude API.